**1080p, 720p and 1366×768 for computer use on Claude Sonnet 5**

1080p is the image resolution that Anthropic's internal testing shows to be a good balance of performance and cost for computer use on Claude Sonnet 5. For particularly cost-sensitive workloads, 720p or 1366×768 are lower-cost options that retain strong performance. Run your own tests to find the ideal settings for your use case. Experimenting with the effort parameter, which trades intelligence against token spend, can also help tune how Claude Sonnet 5 behaves.